**Do I need to keep my own copy of the messages so a Claude tool run can recover from a broken stream?**

No, the TypeScript tool runner (`client.beta.messages.toolRunner`, beta) keeps it for you in `runner.params`. That property holds the conversation up to the last completed turn; a turn that failed mid-stream never gets appended. What you cannot reuse is the runner object, since a consumed runner can't be iterated a second time. Spread its parameters into a new one:

```typescript
runner = client.beta.messages.toolRunner({ ...runner.params });
```

Suppose Claude fetched the weather for Paris in turn one and the connection dropped during turn two. The new runner re-issues turn two only, and the Paris lookup is not executed again. Put a cap on consecutive failures around this step, and rethrow API errors rather than retrying them.